Two ports on the same MCP host mean two entries in the settings of a self-hosted Claude Managed Agents server, each written as `host:port` in `mcp.allowed_hostnames`. Opening all ports takes the hostname by itself instead, and you must never mix that with port entries for the host. To let an allowed host resolve to a private address, name it under the file-only `mcp.private_hostnames` too.

```yaml
mcp:
  allowed_hostnames:
    - tools.example.com:8443
    - tools.example.com:9443
    - wiki.internal.example.com
  private_hostnames:
    - wiki.internal.example.com
```